**Local environment serving in Claude Code**

Local environment serving for all users was the stated purpose of a subcommand that Anthropic added to Claude Code's external builds in version 2.1.51. The related feature, Remote Control, then reached more people when version 2.1.58 expanded it to more users. At the command line, the subcommand is typed as `claude remote-control`.